**The homepage is optional for invoiced-billing apps**

An app's homepage normally determines its domain in Linked billing: a homepage at `https://www.example.com` gives the domain `example.com`, which the owner proves when publishing. Neither is needed when the owner's organization has invoiced billing, where Anthropic invoices API usage and no prepaid credits are bought. The app can be published without a homepage, and no domain is proven. Client authentication must still be set up beforehand. Linked billing is in beta as part of Claude Platform OAuth.